# Questions and answers about AI Fluency for Scientists (beta)

**Who is this Claude Academy course written for?**
It is meant for working life scientists, including bench, computational and clinical researchers.

**Can someone take it without having used AI before?**
Yes. No AI experience is needed.

**What is a lesson like?**
Each takes between 2 and 7 minutes. Most are hands-on exercises that the learner carries out in Claude.

**Which abilities does it teach?**
It names three. The first is getting help with the analysis of sensitive data without sharing that data. The second is requesting answers that can be checked, because the code, assumptions and sources are shown. The third is handing off an entire workflow and testing whether the result deserves trust.

**How is the material organized?**
There are six sections, in this order:

1. Lay the groundwork
2. Give AI the context and goals it needs
3. Build good habits for working with AI
4. Learn to work agentically
5. Find the edge of Claude's evolving capabilities
6. Set benchmarks for the progress that matters to you

**Why does context come up so early?**
Context is what Claude reads before it replies. AIs, Claude included, tend toward generic answers unless they know something about the user's work, so the course counts supplying the right context as a key AI fluency skill. "Give AI the context and goals it needs" covers what an AI must know to be helpful and how to make that context persist between sessions.

**Where is workflow handoff covered?**
"Learn to work agentically" shows how to hand over a whole workflow and how to know whether its result can be trusted.